Claude's accepted age verification methods are three ways to confirm that a user of Anthropic's consumer product is 18 or over. Facial age estimation works from a selfie, ID verification works from an uploaded photo of an ID, and Yoti's Digital ID app shares a verified "over 18" attribute. The available options may vary, so not every method is necessarily offered.